**Q: Everybody knows a bigger score is better. Why would I spell that out on my custom Claude hillclimb page?**

A bare number doesn't carry that information. Someone who opens the page and sees 0.31 move to 0.24 can't tell an improvement from a regression without knowing what is being counted. When a hand-written eval or hillclimb page shows a score, the top of the page says two things about it: what the score measures and which way is better. A line such as "Score: share of cases the grader passed; higher is better" does the job. It sits with the other opening details, including flow, cases x reps, grader, model and build time.